**When I batch several strings in one HTTP call to Voyage AI, how do I tell which vector belongs to which string?**

Read the `index` field. The Atlas Embedding and Reranking API returns JSON whose `data` array has one item per embedding, and `index` is 0 for the first input and 1 for the second:

```json
{
  "object": "list",
  "data": [
    {"object": "embedding", "embedding": [-0.013131560757756233 /* ... */], "index": 0},
    {"object": "embedding", "embedding": [-0.0069352793507277966 /* ... */], "index": 1}
  ],
  "model": "voyage-4",
  "usage": {"total_tokens": 10}
}
```

Each item is tagged `"object": "embedding"` and keeps its floats under `embedding`. At the top level, `object` is `"list"`, `model` names the model (`voyage-4` in this example), and `usage.total_tokens` reports token usage. The same response therefore gives you both the vectors and the token count.